**Getting unsigned contracts out of DocuSign for review**

A small business owner may have contracts waiting in DocuSign for signature and want Claude to review them. In Anthropic's Small Business plugin, Claude gets those contracts by pulling the envelopes that await signature through the DocuSign MCP connector, which gives Claude DocuSign tools such as `getEnvelopes`. The instructions for doing this come from `docusign-fetch.md`, a reference file of the plugin's contract-review skill, published in the anthropics/knowledge-work-plugins repository on GitHub.